**Q: What does the gopls plugin actually add to Claude Code?**

Four capabilities, according to the Go LSP (gopls) listing in the Claude plugin marketplace: intelligent code navigation, real-time diagnostics, code completion and automated refactoring. All four apply to Go projects. Navigation is moving through the code to reach related pieces, diagnostics are reports of problems in the code, completion proposes code to fill in, and refactoring restructures existing code. The plugin supplies these by integrating gopls, the official Go language server, into Claude Code.